# Spot the mistake: three Rust snippets for Claude

Each item misuses the Anthropic Rust SDK, a beta library whose minor releases before 1.0 can include breaking changes. Try to find the flaw before reading the answer.

**1.** A developer targeting Claude Models on Google Cloud (Google managed) runs `cargo add anthropic --features google-cloud`.

*Answer.* That Cargo feature serves the Anthropic managed offering, through the module `google_cloud`. The Google managed offering needs the `vertex` feature and the builder from its own module, with a region and project:

```rust
use anthropic::platforms::vertex;

let client = vertex::ClientBuilder::from_env()
    .region("global")
    .project("my-project")
    .build()?;
```

**2.** A teammate looks for a feature named `bedrock-mantle`, reasoning that six platform modules imply six features.

*Answer.* Five features cover the six modules in `anthropic::platforms`. The single `bedrock` feature covers both Amazon Bedrock modules: `bedrock_mantle` for `bedrock-mantle` and `bedrock` for `bedrock-runtime`. The others pair one to one: `aws` with `aws` (Claude Platform on AWS), `vertex` with `vertex`, `google-cloud` with `google_cloud`, and `foundry` with `foundry` (Microsoft Foundry).

**3.** This code is meant to use a beta API feature on the Claude API:

```rust
let question = BetaMessageParam::user("Hello, Claude");
let params = MessageCreateParams::builder()
    .model(Model::ClaudeOpus5_6)
    .max_tokens(1024)
    .messages([question])
    .build();
let message = client.messages().create(params).await?;
```

*Answer.* `BetaMessageParam` is the right choice, since beta calls use the types in `anthropic::types::beta`, but two things are missing. The request never names its beta, so add a builder call such as `.add_beta(AnthropicBeta::ContextManagement2025_06_27)` before `.build()`. The last line must also go through the beta client: `client.beta().messages().create(params).await?`.